**Can Claude Cowork recheck a competitor monthly, even with my laptop off?**

It can run monthly, but a scheduled task that uses a folder on your computer needs that computer on and awake, with the Claude desktop app open. To create the task, open Scheduled in the sidebar or ask Claude. This prompt runs a custom skill you saved earlier as `/competitor-comparison`:

```text
Set up a scheduled task for the 1st of each month: run /competitor-comparison against the competitor's public pages and the sources in this folder, refresh the Excel matrix, and draft a summary of what changed for me to post to #competitive.
```

Each run re-reads the public pages, updates the matrix and drafts the summary for you to post.